Opus and Sonnet of the Claude 3 era differed in how they handled missing information, according to a reference answer in the evaluation set of the Claude Cookbook's Retrieval Augmented Generation guide (July 2, 2024). Opus was more likely to ask the user for whatever was missing. Sonnet tended to infer reasonable values on its own and proceed. The comparison was written for those older models and describes their tendencies as of that date.